The quarterly maintenance list at a fitness-class scheduling startup includes swapping out long-lived tokens. One of them belongs to the link between Claude and the class-calendar MCP server, and the on-call developer's rough plan is to uninstall everything and start over.

A reinstall isn't necessary. The Anthropic Helm chart for MCP tunnels on Claude Platform (research preview) has a value for rotation, `tunnel.tokenVersion`. In this programmatic-access deployment, `values.yaml` currently reads:

```yaml
tunnel:
  tokenVersion: "1"
```

The developer increments it:

```yaml
tunnel:
  tokenVersion: "2"
```

The edit alone changes nothing in the cluster, because the tunnel token rotates on the next upgrade of the release. When the setup component re-runs for token rotation, it reuses the tunnel ID stored in the `mcp-tunnel` Secret and never creates a second tunnel.